An agent in Claude Managed Agents (beta) is a persisted, versioned configuration holding `model`, `system`, `tools`, `mcp_servers` and `skills`. Creating one with `POST /v1/agents` is the required first step, because every session refers to an agent that already exists. When the agent's behavior needs to change, send the change to `POST /v1/agents/{id}` instead of creating a replacement. An update that changes the agent produces a new immutable version. Sessions already running keep the version they were pinned to, and new sessions get the latest unless they pin one explicitly.